Admin API is the name of a Claude Platform interface that Anthropic released on November 21, 2024. It gave users programmatic management of their organization's resources, meaning that code could carry out the management work. The focus of the release was the organization and what belongs to it on the platform.